The 16-day rule tells a Security posture integration when it may delete an activity `id` from the store it uses to deduplicate reads of the Compliance API Activity Feed. Deletion is allowed only if the `id` was stored more than 16 days before the latest recorded start of a completed daily re-read, the once-a-day run with a 15-day look-back window. The age is counted from that recorded start, not from the current time.